**Q: I'm a student, and I've got a question about my Claude account through school and about how the Claude tool in Canvas works for my course. Who am I supposed to ask?**

Contact your university's administrator or administrators. Anthropic encourages anyone with questions about a Claude for Education plan account, or about the Claude LTI (the integration that connects Claude for Education to Canvas LMS), to take them there. The Claude LTI is set up by Claude for Education administrators and Learning Management System (LMS) administrators, who create the developer key in Canvas, install the app and enable the Canvas connector in Claude for Education.